**Seeing a Managed Agents workflow failure before the run closes**

A workflow run that fails in the beta Claude Managed Agents API reports its error twice with identical content: first in a dedicated error event, then in `result.error` on the closing `workflow_run.status_ended` event. The dedicated event also covers errors that stop a run from existing at all, and then its `workflow_run_id` is `null`, which client code has to handle. Its type is `workflow_run.error`.